**Last-call message: borrowed placement rules**

The last-call message warns Claude, one turn ahead of a cap on calls per task, that its next call is the final one. It is positioned the same way as the elapsed-time clock, the running time display shown to the model. Either it goes in as a new message, or, in the in-message form, it is added at the end of each of that turn's tool results. Check the target model's migration notes beforehand, as some models read harness text inside or straight after a tool result as a possible prompt injection.